**Testing that Claude Code's organization sign-in is enforced**

After deploying managed settings that make the organization sign-in mandatory, test them with a developer who is signed out, either through `claude auth logout` or by never having signed in. That developer runs `claude`. A session that opens anyway calls for two checks: whether Claude Code is at least version 2.1.336, and whether the file is readable by developers' accounts. When the requirement works, Claude Code exits after printing `This computer's managed settings require a sign-in to Anthropic`.